# npm, CDN and Angular: loading the Zoom Video SDK UI Toolkit on the web

Built on Zoom Video SDK, the Video SDK UI Toolkit supplies a low-code video chat UI whose ready-made components replace hand-built interface work. The partner-built Zoom plugin, part of Anthropic's knowledge-work-plugins repository, documents it in its video-sdk skill and gives two ways of loading it on the web, plus one step specific to Angular.

**With npm**, the package is installed into the project, and both the script and the stylesheet arrive through imports:

```bash
npm install @zoom/videosdk-zoom-ui-toolkit --save
```

```javascript
import uitoolkit from "@zoom/videosdk-zoom-ui-toolkit";
import "@zoom/videosdk-ui-toolkit/dist/videosdk-zoom-ui-toolkit.css";
```

**With the CDN** (content delivery network), the page loads both files from source.zoom.us, and the toolkit is read from the global `window.UIToolkit`:

```html
<link rel="stylesheet" href="https://source.zoom.us/uitoolkit/2.3.5/videosdk-zoom-ui-toolkit.css" />
<script src="https://source.zoom.us/uitoolkit/2.3.5/videosdk-zoom-ui-toolkit.min.umd.js"></script>
<script>
  const uitoolkit = window.UIToolkit;
</script>
```

**In Angular**, the stylesheet is listed in the `"styles"` array of `angular.json`:

```json
"styles": [
  "node_modules/@zoom/videosdk-ui-toolkit/dist/videosdk-zoom-ui-toolkit.css"
]
```

The routes differ in where the toolkit object comes from. An npm project gets it as the package's default import, and a CDN page takes it from `window`, though both examples name it `uitoolkit`. They also differ in versioning, since the CDN URLs contain the version 2.3.5 and the npm command names no version.

One detail is easy to miss. As the plugin's reference writes them, the install command and script import use `@zoom/videosdk-zoom-ui-toolkit`, whereas the CSS import and the Angular path begin with the shorter `@zoom/videosdk-ui-toolkit`.